**I time my Claude calls in an Anthropic SDK middleware and treat each measurement as the total duration of one API call. Is that safe?**

No, because middleware runs per attempt, not per API call. The Anthropic SDK retries automatically, and each attempt to send the request passes through every middleware again. If one API call from your code takes three attempts, a timing middleware produces three measurements, each covering a single attempt, and a logging middleware writes its entries three times. Your code still receives the result only after the last attempt. Read the middleware's numbers as per-attempt timings. A measurement matches one API call one-to-one only when the SDK made no retry for that call.